**Matching key identifiers between a tunnel's two certificates**

A server certificate for MCP tunnels on Claude Platform (research preview) has to point back at its issuer by key identifier. Its `AuthorityKeyIdentifier` must equal the `SubjectKeyIdentifier` of the certificate authority (CA), so a CA lacking that extension is not compliant. The CA must also declare itself as one and be permitted to sign certificates, expressed by a critical `BasicConstraints` extension with `CA:TRUE` and by `keyCertSign` in `KeyUsage`. Teams running their own PKI need to check all of these.